**Prompt caching depends on repetition**

Prompt caching is a Claude API cost technique for context that is sent more than once. It has two limits. The first request receives no discount at all. Later requests are cheaper only for the cached portion, which is billed at a cache-read price that varies from model to model, so a single savings figure does not describe every model. In the Python SDK the simplest way to enable it is a top-level `cache_control={"type": "ephemeral"}` on `client.messages.create(...)`.